**Finding a team's most demanding Claude sessions**

Which sessions involved the hardest tasks, saved the most time, had Claude working independently the longest, or called for the most expertise? Organizations on Claude Enterprise plans can see the top scorers on these four measures in a smart report, an analysis Claude writes after reading a sample of a team's transcripts. The place to look in the report is titled "Complex, autonomous work."